Twenty-three bullet points fill the write-up for a server-log summarizer that runs on the Claude API. Its author listed every small tweak he touched while trying to cut the wait, so the effort would look thorough. He left out that he never tested two promising ideas, since admitting it felt like a weakness.

The write-up shows two known failure modes of Claude API latency optimization at once: padding the list with items that don't matter, and hiding what wasn't tried. A useful report covers the handful of things that bear on the decision and says plainly what is untested.

He rewrites it. Under "What was tried" he keeps the few options that affect the choice and what happened with each. Under "What's left, and the next step" he names the two untested ideas. Each change carries a tag: *measured* (timed and checked on the eval), *proposed*, or *quality not checked* (timed at most).